`offline_access` is a scope that Claude Desktop on 3P can request when a gateway or Amazon Bedrock sign-in falls back from the OS identity broker to the browser through `browserFallback` (version 19.28495.1 or later). The broker never asks for it, so grant consent for the scope if your Entra tenant requires that. After a fallback, the app stores any refresh token that Entra ID returns. Leave the fallback off if your organization allows only the broker to hold refresh tokens.